**Q: Apart from the eval runs themselves, what else should go into the cost and time plan for iterating on a Claude app?**

Two things are easy to miss. First, each round of a hill-climb loop includes analysis turns, where a model reads transcripts and proposes the next change. Add a rough allowance for them to the budget. They are typically small relative to the eval itself, so a precise figure isn't needed.

Second, the plan needs the wall-clock time of one pass, and that number should be measured. Time a real run from start to finish, then scale the result to the full pass. Don't substitute an estimate for the timed run.